A script at a travel-guide publisher builds one YAML file per environment from a spreadsheet of values. Its author added a column for the mail account's secret, expecting it to land next to the account name like everything else.

For a self-hosted Claude Managed Agents server, that column has to be handled separately. `mail.password`, the password for `mail.username`, is environment only: the server takes it from `CMA_MAIL__PASSWORD`. On Docker Compose and Kubernetes, the remaining email settings (host, port, sender, recipients, username and `console.url`) go in the settings file, so the script can keep generating those.

On Docker Compose, the password belongs in `.env`, in single quotes:

```text
CMA_MAIL__PASSWORD='your-password'
```

A single quote inside it is written `\'`, and it can't have a backslash at the end or right before a single quote. On Kubernetes, it goes in the `cma-server-keys` Secret, or the one named by `server.secretName`.